**Prompt Review: An Unmarked Example in a Claude Meal Plan Prompt**

A teammate submitted this draft of a prompt that asks Claude to write meal plans for athletes. It includes one sample input and one sample response.

```
Write a meal plan for the athlete.

[example athlete details]
[example meal plan]
```

**Comment 1: The example has no XML tags.** Nothing marks which text is the sample input and which is the sample response. Always use XML tags to structure examples for Claude. Put `<sample_input>` around the input and `<ideal_output>` around the response, so that it is clear what each part represents.

**Comment 2: The example is not introduced.** The draft moves from the instruction to the sample with no label. Be explicit about what is being shown. A line such as "Here is an example input with an ideal response" is suitable.

**Comment 3: The draft never says why this plan is ideal.** The pair alone shows a format. An explanation of what makes the output good helps Claude understand the reasoning behind good responses too. It goes right after the closing `</ideal_output>` tag.

Here is the revision with all three comments applied:

```
Write a meal plan for the athlete.

Here is an example input with an ideal response.

<sample_input>
[example athlete details]
</sample_input>

<ideal_output>
[example meal plan]
</ideal_output>

This example is well-structured, provides detailed information 
on food choices and quantities, and aligns with the athlete's 
goals and restrictions.
```

The sample content is unchanged between the two versions. The revision adds an introduction that announces the example, tags that separate its two halves, and a closing sentence that names the qualities to reproduce.